# Questions about `ultrathink` and effort limits in Claude Code

`ultrathink` is a prompt keyword that requests deeper reasoning for one turn. In supported setups it also raises that turn to the `xhigh` effort level, and the terminal shows the word in rainbow colors when it can.

**Can an effort limit keep the word from turning rainbow?**
Yes. Raise your own `maxEffortLevel` to `xhigh` or above, or ask an organization admin to raise the organization's effort limit. A `CLAUDE_CODE_EFFORT_LEVEL` variable set below `xhigh` should be unset.

**My admin put `effortLevel` in managed settings. Am I locked to it?**
No. Claude Code applies that value at the settings step of its effort resolution order, and `/effort` or `--effort` can still change the level. The setting that keeps users at or below a level is `maxEffortLevel`.

**No limit applies, and the word is still plain. What else can I check?**
Position and model. Begin a new turn whose prompt does not start with `/`, and type the word outside any quotes, brackets, path or command. With `/model`, switch to Fable 5.1 or later, Opus 5.5 or later, Sonnet 5.5 or later, or Haiku 5.5.

**What if the keyword can't raise turns in my setup?**
One such setup is a Claude Code version before v2.1.347 on Amazon Bedrock, Google Cloud's Agent Platform, or a Claude apps gateway. Set the level directly, for example with `claude --effort xhigh`.

**How do I turn the keyword off?**
On Claude Code v2.1.316 or later, set this variable in your shell or in a settings file:

```bash
export CLAUDE_CODE_DISABLE_ULTRATHINK=1
```

It disables the keyword together with the in-context instruction that Claude Code would otherwise add.